**Tuning a prompt without seeing the tips**

To improve a board-game rules assistant, its developer wants to read what the stronger model tells the agent during test sessions. With `claude-opus-5-6` in that role, each message on the event stream is just `[{"type": "redacted"}]`.

In Claude Managed Agents (beta), whether a client can read advice is the policy of the advisor model, the model that the primary thread consults mid-turn. `claude-opus-5-6` returns redacted results. Claude Opus 4.8 returns plaintext, so its advice arrives as readable text. The change goes in the agent's `multiagent` block:

```json
{ "advisor": { "type": "enabled", "model": "claude-opus-4-8" } }
```

Check the advisor tool's model compatibility table first. The agent's model can't be more capable than its advisor, and some agent models pair only with advisors that redact. A model's policy can also change with no API change, so keep handling both `text` and `redacted` blocks. Amazon Bedrock has no advisor models.